Someone who holds the Developer, Billing, Admin, Owner, or Primary Owner role in a Claude Console organization can look up how that organization uses Claude Code through the API. Any of those five roles is enough to open the page. The address to visit is platform.claude.com/claude-code, the Claude Code analytics dashboard for API customers on the Claude Console.